**The stack won't start and `.env` has no database role**

When a self-hosted Claude Managed Agents stack on Docker Compose refuses to start, check whether `.env` names a role for its PostgreSQL database. A database password alone isn't sufficient, because the stack requires the role's name as well. The block that writes the standard `.env` begins with both entries, using `cma_server` as the role:

```bash
CMA_PG_USER=cma_server
CMA_PG_PASSWORD=$(openssl rand -hex 32)
```

The variable to look for is the one on the first line, `CMA_PG_USER`.